`eval_feedback` is an optional field of `grading.json`, the grader agent's output in Anthropic's skill-creator plugin. It holds improvement suggestions for the evals themselves and is present only when the grader identifies issues worth raising. It contains `suggestions`, each with an `assertion` and a `reason`, and an `overall` comment.

```json
"eval_feedback": {
  "suggestions": [
    {
      "assertion": "The output includes the name 'John Smith'",
      "reason": "A hallucinated document that mentions the name would also pass"
    }
  ],
  "overall": "Assertions check presence but not correctness."
}
```